**Fail closed (Agent Proxy request hooks)**

"Fail closed" is the rule that a request hook, the `request` executable of Claude Code's self-hosted Agent Proxy, must not pass a request after its own failure. Exit 0 passes the request even if a program the hook started was killed. Put `|| exit 1` on every read and command. Avoid pipelines, because in `sh` a pipeline's status is its last command's alone. With `grep`, treat only exit 1 as no match.

```sh
IFS= read -r request_line || exit 1
```